**The `ant` CLI and client SDK: update before diagnosing EFS problems**

The `ant` CLI and the client SDK for the Claude API are what the sample code for Enterprise Frontier Safeguards (EFS) relies on. A platform that offers EFS to its customers should confirm that whichever one it uses is the latest version, and do so ahead of any other troubleshooting. Two groups of samples need that version: those for the eligibility list and those for marking customers as eligible.